`anthropic_beta_skill`, a resource of the Anthropic Terraform provider, manages a Claude skill, which is a directory of files with `SKILL.md` at its root. The resource accounts for versions that it did not publish. If someone publishes a version of the skill outside Terraform, the next apply publishes the files declared in the Terraform configuration again.